Readers of a museum's visitor Q&A page see bracketed numbers in Claude's answers but have nowhere to look them up. The web developer wants a short list under each answer showing the quoted sentence and the leaflet it came from.

The Claude API citations feature supplies both pieces: every citation has `cited_text`, the quoted passage, and `document_title`, the title of the document. The `visualize_citations` function in the Claude Cookbook's Citations notebook (Python SDK, `claude-sonnet-5-5`) ends its output with a reference list built from them, one line per unique citation, in the form `[1] "cited text" found in "Document Title"`.

```python
# for each citation not seen before
citations_list.append(
    f'[{citation_counter}] "{cited_text}" found in "{doc_title}"'
)

# after all blocks are processed
final_output = formatted_text + "\n\n" + "\n".join(citations_list)
```

`formatted_text` is the answer with its numbered markers, so the list follows it after a blank line.